An organization operating under a legacy zero data retention (Legacy ZDR) arrangement can't use Claude Fable 5.2 or Claude Mythos 5.2 without express authorization from Anthropic. Its options are to talk to its Anthropic account team or to set retention workspace by workspace. The reason is that both models need 30-day data retention, as Claude Fable 5.1 and Claude Mythos 5.1 do, and Claude API requests from an organization or workspace lacking it fail. Both 5.2 models hold the Covered Models designation.